An editor plugin writes one-line commit messages, and some now come back empty. The plugin allows only a tiny reply length and tells the model not to deliberate. That combination worked on Claude Fable 5.1. On Claude Fable 5.2, the failed Messages API responses contain a `thinking` block, no text, and `stop_reason: "max_tokens"`.

Thinking tokens count toward `max_tokens`, the request's cap on generated tokens, so reasoning can use up a small cap before the commit message begins. On Claude Fable 5.1, the prompt line usually kept the model from thinking, which left the whole cap for text. The same line doesn't keep Claude Fable 5.2 from thinking at `medium` effort and above, where effort is the parameter that controls thinking depth.

The developer either raises `max_tokens` to leave room for thinking or picks a lower effort level.